**The `anthropic-efs-transcripts` source identity**

`anthropic-efs-transcripts` is the source identity under which the transcripts role writes to `transcripts/*` in a customer-held Amazon S3 bucket for Enterprise Frontier Safeguards (EFS) on Claude Platform. The Terraform setup file names the role's policy `anthropic-efs-transcripts-<bucket_name>`. A write has to request SSE-KMS, give the full ARN of the bucket's key and carry `If-None-Match`, so S3 refuses it when the name is taken.

```hcl
{
  Sid      = "TranscriptsWritesNamingTheKey"
  Effect   = "Allow"
  Action   = "s3:PutObject"
  Resource = "${local.bucket_arn}/transcripts/*"
  Condition = {
    StringEquals = {
      "aws:SourceIdentity"                             = "anthropic-efs-transcripts"
      "s3:x-amz-server-side-encryption"                = "aws:kms"
      "s3:x-amz-server-side-encryption-aws-kms-key-id" = aws_kms_key.retention.arn
    }
    Null = { "s3:if-none-match" = "false" }
  }
},
```